A knitting-pattern app uses the Claude API to resize sweater patterns, and it now gets stitch counts right far more often. Its developer got there with `/claude-api hillclimb`, the workflow that runs a fixed eval, reads the failures, changes the code and runs again. Accuracy was the only goal. Now the monthly bill is higher than the subscription price can carry, and knitters complain about waiting for results.

A hill-climb whose goal was neither cost nor latency ends by naming the next workflow when either still matters. For spend, that is `/claude-api cost-optimize`. For speed, it is `/claude-api latency-optimize`. The developer does not need to build a new test set, because both workflows use the eval from the hill-climb to check that quality holds while cost or response time comes down.